A helper function in a brewery's inventory project hunts for credentials and passes them by hand to every client it builds. The author is moving to Claude Managed Agents (beta) with the Python SDK and would like to delete that function. Signing in once with the `ant` CLI makes this possible. After `ant auth login`, both the SDK and the CLI use the signed-in credentials automatically, so the client needs no arguments:

```python
from anthropic import Anthropic

client = Anthropic()
```

One exception matters before the helper is removed. The automatic use of the sign-in applies unless the `ANTHROPIC_API_KEY` environment variable is set. If an old key is still exported in the brewery developer's shell, he cannot count on the sign-in being the credential in use, so he checks that variable first.